Priya, a platform engineer, set up a company sign-in server for Claude Code and gave it a hostname that resolves to a public IP address. Her firewall blocks all outside traffic to it, yet every developer's sign-in is refused.

The server is a Claude apps gateway, and the refusal is deliberate. At sign-in, Claude Code rejects a gateway whose hostname resolves to a public IP address, even when the internet can't reach that address. A gateway can push settings to users' machines, including hooks that run shell commands, so the check helps keep users from accidentally signing in to a malicious gateway on the public internet.

Priya's usual fix is a private address that developers reach on the internal network or over a VPN. If her internal network uses public IPv4 ranges, she can list one range holding both the gateway and the users' machines. Either way, her gateway should stay off the internet.